**`lifecycle` is the retirement signal**

`lifecycle` is the field that tells whether a model has been retired in the beta Claude API's List Models response (`GET /v1/models`). Its value is `active`, `deprecated` or `retired`. The separate `retires_at` field only carries the scheduled retirement date. When a `deprecated` model shows a `retires_at` date that has already passed, its retirement is overdue and has not occurred. Code that needs to detect retirement should therefore check whether `lifecycle` equals `retired`.